**SDK browser toolsets in Python and TypeScript**

The browser toolset class in Anthropic's Python and TypeScript SDKs, in beta, is a way to build on the Claude API's browser use tool, which lets Claude act on webpages in a browser the application runs. A developer supplies a driver, the code that controls the browser, either by starting from a partner's driver or by writing one in Python or TypeScript. The SDK then runs the loop and the checks that the developer configures.